The standing instructions for a software architect's assistant have grown so long that little room is left for the conversation. Vapi ran into this with Composer, its Claude-powered agent for building voice agents. "Our first version was a single giant system prompt with tools bolted on," said Dev Seth, Vapi's Manager, Product Engineering. "The system prompt was consuming more than 50 percent of our context window before a single user message came in." The context window is the amount of text a model can work with at once. Vapi's fix was a modular architecture with three parts: a runtime router, a shared chat kernel and a pluggable UI shell. After the change, adding Composer to a new product surface dropped from around 700 lines of frontend code to around 30.